All of Sam's log sources pass through Cribl Stream, where he cleans them up and sends them onward. Claude is the exception: he has been planning a homemade polling script for it.

The Cribl integration uses the Claude Compliance API to ingest audit activity from both Claude Enterprise and Claude Platform into Cribl Stream over HTTPS as a first-class telemetry stream. It pulls user activities including authentication, chat interactions, file uploads and administrative actions. Sam can then normalize, enrich, mask and route that data alongside the rest of his observability and security pipelines.

For Claude Platform, the Compliance API supplies activity feed events but not prompts or model responses, and customers contact their Anthropic sales team. For Claude Enterprise, the Primary Owner enables the API and an access key is created. The Cribl setup guide covers the connection.